The `matter-briefing` skill of the litigation-legal plugin in Anthropic's claude-for-legal repository is invoked with one argument, the slug that identifies the matter:

```
/matter-briefing [slug]
```

It is intended for requests like "brief me on [matter]" or "where are we on [matter]". The slug is a required input. When it is ambiguous or missing, the skill instructs Claude to ask the user to pick from a list of active matters.